A connector that you set up in Claude to reach one of your apps may behave with limits, or may not be available at all yet, when you use Claude Duet. Similarly, some of your projects may be out of the agent's view for now. Both are known limitations of the Claude Duet research preview. To find out which connectors are involved, check the list of limitations in the help center.